**Q: I'm running the `/claude-for-msft-365-install:setup` wizard for the Claude Office add-in. What has to be true before it moves on to deployment?**

A model has to be confirmed reachable, and the wizard tells Claude to log that verified model's name to the setup log, `~/Desktop/claude-for-msft-365-install-setup.md`. The proof depends on how the add-in reaches Claude. On the gateway path, the 1-token probe request must return 200. On Vertex AI, the admin confirms that the model shows "Enabled" in Model Garden. On Bedrock, a test prompt must still get an answer 15 minutes after the first one, because a first prompt can succeed even if the AWS Marketplace subscription then fails. The check matters because a manifest pointing at an unenabled model deploys fine and then fails silently at the first user message.